A brand coordinator at a bank is checking where the company logo sits on a slide and whether its proportions are locked.

In the pitch-deck skill's PowerPoint XML Reference (Pitch Agent plugin, anthropics/financial-services), a slide image is a `<p:pic>` element:

```xml
<p:pic>
  <p:nvPicPr>
    <p:cNvPr id="99" name="Company Logo"/>
    <p:cNvPicPr>
      <a:picLocks noChangeAspect="1"/>
    </p:cNvPicPr>
    <p:nvPr/>
  </p:nvPicPr>
  <p:blipFill>
    <a:blip r:embed="rIdLogo"/>
    <a:stretch>
      <a:fillRect/>
    </a:stretch>
  </p:blipFill>
  <p:spPr>
    <a:xfrm>
      <a:off x="10800000" y="200000"/>
      <a:ext cx="800000" cy="600000"/>
    </a:xfrm>
    <a:prstGeom prst="rect">
      <a:avLst/>
    </a:prstGeom>
  </p:spPr>
</p:pic>
```

`<p:nvPicPr>` holds the ID, the name and the `noChangeAspect="1"` lock he is looking for. In `<p:blipFill>`, `r:embed` points to a relationship ID rather than a file path. `<p:spPr>` gives position and size through `<a:xfrm>`, with `rect` geometry. This logo sits top right, at x=10800000 and y=200000 in EMUs (914400 per inch). For inserting images, the reference directs people to python-pptx.